`sources.enabled` and `sources.environment_id` share the same layout in the `anthropic_beta_claude_tag_slack_workspace` data source of the Anthropic Terraform provider. The first gives the settings level that the `enabled` setting comes from, and the second does so for `environment_id`. Each has six read-only members, all of type Attributes, one for each possible settings level:

```text
default
slack_channel
slack_default
slack_grid_channel
slack_parent_channel
slack_workspace
```